**Q: So this confused me for a good while. My IDE offers two different `MessageCreateParams` classes in the Anthropic C# SDK. Is one a leftover? Which do I want?**

Both are valid, and each belongs to a different client path. The official C# SDK for the Claude API defines `MessageCreateParams` in `Anthropic.Models.Messages` and again in `Anthropic.Models.Beta.Messages`. Choose by the call you make on your `AnthropicClient`:

- For `client.Messages.*`, use `Anthropic.Models.Messages.MessageCreateParams`.
- For `client.Beta.Messages.*`, use `Anthropic.Models.Beta.Messages.MessageCreateParams`.

The first is the non-beta type and the second is its beta-endpoint equivalent. Watch for the same duplication with `Speed`, which is also defined in both namespaces. If your IDE adds a `using` directive for you, check that it picked the namespace matching the path you call.